**I've spent twenty years in banking operations, and manual processes were always seen as the careful way to do things. I assume Anthropic's guide on AI agents for finance still treats them as the safe option?**

It argues otherwise. Anthropic's financial services guide to building autonomous AI agents acknowledges that manual technologies and processes were once hallmarks of prudent risk management, but it says they now create operational bottlenecks that limit growth and innovation. The guide places that argument alongside three sources of mounting pressure on financial institutions. One is aging infrastructure that requires costly modernization. Another is digital-native competitors, who are capturing market share. The third is customers, who expect real-time, personalized financial experiences.